Aiko is a graduate student who uses Claude Code to maintain her lab's analysis scripts. A shell command that Claude ran has just failed, and she has been guessing at causes because she hasn't read the actual error text. Bash sandboxing is on, so Claude's commands run in a sandbox that restricts where they write and which hosts (websites or servers) they reach.

The transcript viewer in Claude Code is where she can read the failed command's error. Pressing `Ctrl+O` opens it.

The exact wording matters, since different messages have different fixes. `Connection blocked by network allowlist` calls for allowing the host. `Read-only file system` when writing a file calls for fixing the write path. `Permission denied (publickey)` calls for checking SSH access.